**Admin distribution of Claude skills and plugins**

Admin distribution in a Claude organization can take three forms: admin-provisioned skills, group-scoped plugins and a GitHub-synced marketplace. Skills are instructions that tell Claude how to do a task, and plugins are packages of skills plus connectors. An admin-provisioned skill is supplied to users by admins, as with a branding skill given to every user. A group-scoped plugin is visible to or auto-installed for chosen groups.